A QA engineer reviewing a colleague's transcript storage sees an entirely green test report and is about to note that session summaries work. Then she reads the class and finds no summary code in it at all.

The report came from the conformance suite for `SessionStore` adapters in the Claude Agent SDK for TypeScript examples. A `SessionStore` is the adapter that stores session transcripts in a backend, and some of its methods are optional. When an adapter doesn't implement an optional method, the suite's checks for that method pass without testing anything. A green result is therefore not evidence that an optional method exists or works.

Her colleague had copied the reference Redis adapter, which explains the gap. None of the reference adapters (S3, Redis or Postgres) implements the optional `listSessionSummaries` method. To learn which optional behavior was really tested, she looks at which methods the class defines.